**Q: I'd rather not delete anything. What else can I do when a Claude Tag Bundle runs out of room?**

That depends on which limit you reached. Deleting an item first works for both errors, but each has its own alternative:

* **`credential_limit_exceeded`:** Use another Bundle for the new credential.
* **`domain_limit_exceeded`:** Add the host to an existing domain entry instead of creating a new one. Choose an entry that has the action, ports, methods, and paths that you want for that host.

Your caution fits credentials in particular, because deleting a credential can't be undone. Both errors have status `400` in the Claude Tag API, which is in beta and available to Claude Enterprise organizations only.